**How should my handler decide whether a personal-settings change in the Compliance API Activity Feed is account-scoped?**

Read the `organization_id` on each `claude_user_settings_updated` activity, the type recorded when a member changes personal settings. A `null` value makes it an account-level activity. Those are recorded only for members on domains the parent organization has verified, and only a parent-organization key returns them. A populated value means the activity belongs to the organization named in that field, and the account-level rules, including the verified-domain condition, don't apply to it. The activity type alone can't settle the question, because the same type appears in both forms. Branch on the field for every entry instead of hard-coding one scope for the type.